The service that Mateo integrates for a shipping firm hands out access tokens that soon stop working, so a fixed value in his Claude Code plugin goes stale.

For tokens that change or expire, the authentication reference in the plugin-dev toolkit's mcp-integration skill uses a helper script. The `headersHelper` field in the MCP (Model Context Protocol) server entry points to it (the URL is a placeholder):

```json
{
  "api": {
    "type": "sse",
    "url": "https://api.example.com",
    "headersHelper": "${CLAUDE_PLUGIN_ROOT}/scripts/get-headers.sh"
  }
}
```

The script fetches a fresh token and outputs the headers as a JSON object:

```bash
#!/bin/bash
# Generate dynamic authentication headers

# Fetch fresh token
TOKEN=$(get-fresh-token-from-somewhere)

# Output JSON headers
cat <<EOF
{
  "Authorization": "Bearer $TOKEN",
  "X-Timestamp": "$(date -Iseconds)"
}
EOF
```

Mateo swaps the stand-in `get-fresh-token-from-somewhere` for the command that obtains his service's token. The example also adds an `X-Timestamp` header generated with `date -Iseconds`.